**Q: One engineer on our team ends up handling most incidents. How does oncall-kit decide routing, and what does it do about that?**

To propose the routing tree for `ONCALL.md`, Anthropic's oncall-kit `oncall-setup` skill has Claude cross CODEOWNERS (or module ownership) with who actually responded per failure class in the incident threads. Where the two disagree, Claude is to flag a question for Phase 2 (Interview) rather than guess. If one person handled most incidents across classes, Claude is to flag a bus-factor finding for the Interview. The framing must be team resilience, for example "routing currently depends heavily on one responder; do you want the tree to distribute this?", and never commentary on the person. The skill tells Claude not to route around the concentration itself.